A code reviewer that works from a repository and GitHub's tools may have no use for searching or fetching web pages. Claude Managed Agents, in beta, lets you keep the `agent_toolset_20260401` toolset on the agent while turning off just those two tools by name. The per-tool switches are listed in the toolset's `configs` array, shown here with the Python SDK:

```python
agent = client.beta.agents.create(
    name="Code Reviewer",
    model="claude-opus-5-6",
    system="You are a code review assistant with access to GitHub.",
    mcp_servers=[
        {"type": "url", "name": "github", "url": "https://api.githubcopilot.com/mcp/"},
    ],
    tools=[
        {
            "type": "agent_toolset_20260401",
            "configs": [
                {"name": "web_search", "enabled": False},
                {"name": "web_fetch", "enabled": False},
            ],
        },
        {"type": "mcp_toolset", "mcp_server_name": "github"},
    ],
)
```